`org_api_key_limit_exceeded` is an error code of the Claude API's Enable API Key endpoint, `POST /v1/organizations/api_keys/{api_key_id}/enable`, which turns a disabled API key back on. It comes with HTTP status 400 and means that the organization has reached its limit of active API keys. The code is the value of `error.details.error_code` in the response body.